**Walk me through it, please: by the third turn of a Claude API conversation, what is the model actually reading as input?**

It reads everything so far. Turn 1's input is your first message, and its output is Claude's reply. Turn 2's input is that message, that reply, and your second message. Turn 3's input holds both earlier messages, both replies, and your third message. In standard API requests, previous turns are preserved completely, so tokens accumulate progressively in the context window (the text the model can reference, including its response). This continues until the window's limit cuts off the output. Chat interfaces such as claude.ai can also manage the window on a rolling "first in, first out" basis, which differs from this standard API pattern.